**`use` lines for the PDF workflow**

*A colleague pasted me a snippet that uploads a PDF to Claude and asks about it, but cut off the top of the file. It mentions `Upload`, `DocumentBlockParam` and `ContentBlockParam`. I'm new to this crate, so which paths do those come from?*

Those three types come from two places in the Anthropic Rust SDK:

```rust
use anthropic::Upload;
use anthropic::types::messages::{ContentBlockParam, DocumentBlockParam};
```

`Upload`, which describes the file you send to the Files API, is imported directly from `anthropic`. The two block types come from `anthropic::types::messages`. `DocumentBlockParam` refers to the uploaded PDF by its ID through `from_file_id`, and `ContentBlockParam` supplies the text prompt through `ContentBlockParam::text(...)`. With those imports in place, a line such as `Upload::from_path("report.pdf").await?.content_type("application/pdf")` can use the short type name.